**Support staff need to look back at old agent conversations, but nobody should add to them. Archive or delete in Claude Managed Agents?**

Archive them. In Claude Managed Agents (beta), archiving a session stops new events from being sent to it and keeps its history, which matches what your support staff need. Deleting is for sessions whose history has no further use: it is permanent, and it removes the session's record, its events and the sandbox associated with it. Neither call works while the session is `running`, and either may return a 400 error if a workflow run is open. In the Python SDK:

```python
client.beta.sessions.archive(session.id)  # history preserved, new events blocked
client.beta.sessions.delete(session.id)   # permanent
```